`email_verified` appears only on ID tokens issued at sign-in, so an app using signing in with Claude (Beta Service) has to carry the result forward itself. At every sign-in, save two things: the email address, and whether the ID token contained `email_verified`. When a later refresh delivers an address, compare it with the saved one. A match keeps the status recorded at sign-in. A mismatch means the new address counts as unverified.